Receipts, the Claude Code plugin that writes a personal impact report, draws on two local inputs. It reads the user's Claude Code session transcripts stored in `~/.claude/projects`, and it cross-references them against local git history. To get that history, Receipts runs read-only git commands in the projects that the transcripts mention.